Twice this quarter, a deal desk analyst named Mei found that a signed order form described different terms from what the sales rep had logged. She now keeps two windows open and compares them line by line.

The Salesforce connector can take on that comparison as part of contract to ledger extraction in Claude Cowork, the workflow in which Claude pulls ASC 606 fields from executed contracts into a revenue recognition intake sheet. With it connected, Claude cross-checks deal terms against what the opportunity record says was sold. This connector is optional for the workflow, so a team that doesn't need the check can leave it out. Mei adds it with the Connect button, as with any other tool that Claude should use, and she controls its permissions and access. It sits alongside the Ironclad connector for contracts and the NetSuite connector for the rev-rec schedule.